Hoping to give its backup model a gentler persona, a debate-practice app put a different system prompt inside the backup's configuration. The Claude API answered with a 400 error.

In the server-side fallback beta, each entry of the `fallbacks` list describes one retry after a safety classifier's refusal, and it accepts five keys: `model`, `max_tokens`, `thinking`, `output_config`, and `speed`. Any other key, `system` included, causes the 400. An entry's `thinking` also can't have the type `between_tools`.

```json
{"model": "<permitted fallback model>", "thinking": {"type": "disabled"}}
```

Removing `system` from the entry fixes the error. The backup receives `messages`, `system`, `tools`, `tool_choice`, and the other fields unchanged from the original request. Every attempt is built from that original request plus its own entry, so a value set on the first entry never passes to the second.